A technical lead is writing an internal guide to the plugins his team uses with Claude, and he wants an exact record of what the Moda design plugin offers for its design surface. Moda's listing says the plugin gives Claude a real design canvas for presentations, sales collateral, and marketing assets. Among its tools, the named actions it makes available to Claude, twelve begin with `canvas_`:

```
canvas_apply_markup
canvas_create
canvas_delete
canvas_edit
canvas_edit_image
canvas_import_pages
canvas_list
canvas_read
canvas_screenshot
canvas_search
canvas_share
canvas_update
```

He copies all twelve into the guide as spelled. They form the largest group in Moda's tool list, which also has four brand tools and eight others.